**Q: Foundry, Azure-hosted deployment, Claude Opus 5.5. Fast mode: yes or no?**

Yes. Fast mode for Claude Opus 5.5 became available on Claude in Microsoft Foundry on October 15, 2026, for deployments hosted on Azure. Your setup meets both conditions of that release: the model is Claude Opus 5.5, and the deployment is hosted on Azure. The announcement covered that combination only, so don't read it as applying to other models or other kinds of Foundry deployment. On the same date, fast mode left research preview for Claude Opus 5.5, while it stayed in research preview for Claude Opus 5 and Claude Opus 4.8.